Setting `Resource` to a workspace ARN accomplishes nothing for reading or testing telemetry destinations on Claude Platform on AWS, because those AWS IAM actions apply at account scope and call for `Resource: "*"`. Under the base path `/v1/organizations/telemetry_destinations`, a `GET` on the collection needs `ListAccountTelemetryDestinations`, a `GET` on `/{id}` needs `GetAccountTelemetryDestination`, and a `GET` on `/{id}/workspaces` needs `ListAccountTelemetryDestinationWorkspaces`. A `POST` to `/{id}/test` needs `TestAccountTelemetryDestination`. Their service prefix is `aws-external-anthropic`.